According to Anthropic's Messages API reference, a model performs better with a custom tool when it has more information about what the tool is and how to use it. The reference therefore says that "Tool descriptions should be as detailed as possible." Plain language can also be used to stress the important parts of the JSON schema that defines the tool's input. The place for this text is `description`, an optional string on the custom `Tool` object.